Not every infrastructure problem in an eval run announces itself as an error. Some harnesses give the broken case a zero, so it sits among real misses by the Claude-powered app until someone reads the transcript and sees exhausted retries, a stall ceiling or an empty output. Other problems are visible at once because the case errors with nothing to score: failed auth, a timeout, rate limiting, faulty environment setup. When `/claude-api hillclimb` categorizes failures, the silent zeros and the outright errors share the harness/infra bucket.